Claude only compares against an authorization server's `https://` identifier and never opens a connection to it, so an internal value like `https://sso.example.corp:8443` from the metadata and tokens is fine on a Claude Enterprise MCP tunnel connector. The sign-in URL has stricter needs. Members' browsers load it, so it carries their host and port, uses `https://`, sits on the public internet or the corporate network, and stays out of `tunnel.anthropic.com`. In **Tunnel OAuth configuration**, the first value goes in **Issuer** and the second in **Authorization endpoint**.